# Lab exercise: one prompt, three web fetch configurations

**Goal:** compare how Claude's web fetch tool handles a long page under different tool definitions, using the Python SDK on the Claude API.

**Step 1: baseline.** Run the basic version. Replace the example address in the user message with a long public page.

```python
import anthropic

client = anthropic.Anthropic()

response = client.messages.create(
    model="claude-opus-5-6",
    max_tokens=4096,
    messages=[{"role": "user", "content": "Please analyze the content at https://example.com/article"}],
    tools=[{"type": "web_fetch_20250910", "name": "web_fetch", "max_uses": 5}],
)
print(response)
```

**Step 2: shape the content.** Add two optional fields.

```python
tools=[{
    "type": "web_fetch_20250910",
    "name": "web_fetch",
    "citations": {"enabled": True},
    "max_content_tokens": 100000,
}]
```

`citations` enables citations for what was fetched. `max_content_tokens` sets the maximum content length in tokens, and longer text is truncated. The value 100000 is only illustrative, so pick a smaller one to observe truncation. PDFs and other binary content are outside this limit.

**Step 3: filter.** Narrow the prompt to one section of the page and change the version.

```python
tools=[{"type": "web_fetch_20260318", "name": "web_fetch"}]
```

Any version from `web_fetch_20260209` onward enables dynamic filtering: Claude can write and run code that discards irrelevant material before the content is loaded into context, which lowers token costs. The list still holds a single tool, because the API switches on code execution for the request by itself. This step needs a Claude 4.6 or later model or Claude Mythos Preview, and it is unavailable on Microsoft Foundry deployments hosted on Azure.

**Step 4: extend.** Repeat step 3 with a table-heavy webpage and with a PDF. Structured web data, PDFs and sections of long documents are the cases where dynamic filtering is particularly useful.